**`start.sh` and its pollers in the Archil EDGAR demo**

`start.sh` in the Archil EDGAR demo (anthropics/claude-quickstarts) launches `WORKERS` pollers, 3 by default. A poller is a host process that claims sessions and hands each to `on-work.py`. It serves one session at a time, because the `ant` CLI stops a work item when `on-work.py` returns. Failures are not retried: if `on-work.py` exits non-zero, for example on a bad disk ID or an expired token, the poller stops that work item and the session is not re-queued. Correct `.env` and create a new session.